`meeting-briefing` is one of the skills in Legal, the Claude marketplace plugin for in-house legal teams. It prepares structured briefings for meetings with legal relevance and tracks the action items that result from them. Contract negotiations, board meetings and compliance reviews are the examples that the plugin's listing gives for when to use it.